**How to run the Feature Dev plugin**

Feature Dev is a Claude marketplace plugin that guides feature work through a fixed series of phases. It is started with the `/feature-dev` slash command, which can be used in two ways.

**Option 1: give a description.** Type the command and follow it with a plain statement of what you want built. The marketplace listing uses this example:

```
/feature-dev Add user authentication with OAuth
```

**Option 2: start without one.** Type the command by itself to begin the guided workflow:

```
/feature-dev
```

**What follows.** The plugin takes you through discovery first, then codebase exploration, then a round of clarifying questions. Architecture design comes next, followed by implementation, quality review, and a final summary, making seven phases in all.

**Who does the specialized work.** Three agents ship with the plugin, and knowing their roles helps in reading what they produce. For learning the existing code there is `code-explorer`, which traces execution paths and maps the layers of the architecture to surface the patterns already in use. For design there is `code-architect`, which lays out several possible implementations along with their trade-offs. For checking there is `code-reviewer`, which flags bugs, security issues and convention violations and attaches a confidence score to each finding.

Coding does not begin as soon as the command is entered. The workflow is built to establish context, requirements and design before implementation.